Before a meeting with her co-founder, the owner of a four-person app startup needs to know how fast cash is going out and how long it will last. Her books are in SuperBooks, bookkeeping software for freelancers and small teams, and the SuperBooks connector lets Claude pull financial reports from her own account. The reports named in the SuperBooks listing are profit & loss, burn rate, runway, spending, revenue, balances, top customers and recurring expenses. For her question, she can ask Claude for burn rate and runway. If the co-founder wants to discuss cuts, spending and recurring expenses are available as well, and top customers and revenue cover the income side.